**Per-tool types appearing in typed SDK code for managed agents**

Developers using a typed SDK with Claude Managed Agents found that tool settings became per-tool types with the August 19, 2026 update. At the request level, compatibility held: sending just `permission_policy`, `enabled`, and `name` still worked, because the `type` field was optional and `name` served as the identifier. The structure affected was the `configs` array of `agent_toolset_20260401`.